Amara's plugin has been available in the Claude directory for months, and customers rely on it. She ships an update, learns that the update didn't pass, and fears the plugin has vanished for everyone.

She opens it from **Submissions** in the Claude directory developer portal at claude.ai/directory/manage, where the status still says **Published**. For a plugin bundle, that means a version is live in the directory. A newer version that doesn't pass leaves the published one unaffected.

The card under the status also reports what is happening with any newer version, such as being scanned, waiting with a reviewer, or not passing. With a published plugin nobody normally needs to act. The exception is Amara's case, where the card names a newer version that needs changes.